A developer reading an MCP tool's input schema can tell which parameter is copied into an HTTP header by looking at that property alone, with no second metadata structure to cross-reference. This follows from where SEP-2243, created 2026-02-04 to standardize headers on Streamable HTTP, puts the mapping: inside the JSON Schema of the mirrored property itself, as the `x-mcp-header` extension keyword. A metadata field outside the schema was not chosen. Because the SEP is Final and not updated for later protocol changes, implementers check the current MCP specification as well.